**`bedrock-runtime` + thinking titles: which models have no header caveat?**

Fourteen models get thinking titles (short status lines streamed while Claude thinks) in beta through the Messages API on Amazon Bedrock's `bedrock-runtime` endpoint with no warning about header rejection:

- Claude Fable 5.2, Fable 5.1 and Fable 5
- Claude Mythos 5.2 and Mythos 5.1
- Claude Opus 5.6, Opus 5.5, Opus 5, Opus 4.8 and Opus 4.7
- Claude Sonnet 5.6, Sonnet 5.5 and Sonnet 5
- Claude Haiku 5.5

These models still need the `thinking-display-titles-2026-12-01` beta header. The caveat that they avoid applies to Claude Opus 4.6, Opus 4.5, Sonnet 4.6 and Haiku 4.5, which might answer that header with a 400 error on this endpoint.